Large transcription histories need care in apps built on the Zoom Video SDK for Web, because the result may arrive as a Promise. This warning appears among the five key points in the Zoom plugin's guide to live transcription, published in Anthropic's knowledge-work-plugins repository. The method it concerns is `getFullTranscriptionHistory()`, and code that handles a large history through that call should allow for a Promise being returned.